**Reducing misread instructions when prompting Claude**

Instructions can be understood in a way their author did not intend, and the output is then less accurate than it could be. For Claude 3-era models, the evaluation set in Anthropic's Claude Cookbook guide on retrieval augmented generation (July 2, 2024) records a technique that lowers this risk of misinterpretation and improves the accuracy of what Claude returns. The technique is to include examples in the prompt.